# How to prepare for `/ip-legal:takedown --send`

The send mode of the takedown skill, part of the ip-legal plugin in Anthropic's claude-for-legal repository, drafts a DMCA §512(c)(3) notice. Gathering the following material first answers its opening questions.

1. **Know which matter applies.** If `## Matter workspaces` in the practice-level CLAUDE.md shows `Enabled` as `✗`, which is the in-house default, the skill skips matter handling. If workspaces are enabled but no matter is active, it asks you to run `/ip-legal:matter-workspace switch <slug>` or to say `practice-level`.

2. **Describe the work.** Have its title or description ready, with the US Copyright Office registration number and date if it is registered. Be able to say whether you own it outright or hold an exclusive license with takedown authority, and whether you ever licensed this use or a broader one. The skill puts ownership and authority on the record early because §512(f) cases look at them first.

3. **Locate the material.** Name the platform or service provider and list specific permalinks. Several URLs can share one notice, provided that all of them come from the same service. The statutory standard is "information reasonably sufficient to permit the service provider to locate the material," and the skill's view is that precise URLs are usually enough.

4. **Explain and preserve.** State how the material infringes: as a verbatim copy, as substantially similar, or as a derivative. Keep screenshots or other evidence with the timestamp and URL visible.

5. **Find the output.** Files are written to the active matter's folder:

```
~/.claude/plugins/config/claude-for-legal/ip-legal/matters/<matter-slug>/takedown/<slug>/
```

At practice level they go to `takedown/<slug>/`. The skill never reads another matter's files unless `Cross-matter context` is `on`.